Skills served over the Model Context Protocol (MCP) can include supporting files such as references, scripts, examples and assets, and an agent may need to see what a given folder holds. The Skills Extension offers scoped navigation for this: one call returns the direct children of a directory resource. Servers are not required to provide it. SEP-2640, the Final proposal created on 2026-04-23, names this optional method `resources/directory/read`.